# Troubleshooting: `ResultMessage.result` is empty or `None` (Python Agent SDK)

**Symptom.** An app using the Python Agent SDK (`claude-agent-sdk`) receives a `ResultMessage`, the message that closes a turn, but `result` has no text.

**Check 1: does `subtype` start with `error_`?** On those subtypes `result` is `None` by design and `is_error` is always `True`. The explanation is in `errors`, a list of loop-level strings such as the max-turns message. Only the `error_*` subtypes populate that list. `api_error_status` won't help here, since only `"success"` results fill it.

**Check 2: is `subtype` `"success"` with `is_error=True`?** Three situations produce this pair, and `stop_reason` identifies them: `"refusal"`, `"tool_deferred_unavailable"`, or anything else. The last means that Claude Code reported an error, such as an API error, where a model response would have been. `result` holds the API error string if one is available, but it may be blank. Fall back on `api_error_status` for the HTTP code, `terminal_reason` for the cause, and the content of the preceding `AssistantMessage`.

**Check 3: is `num_turns` equal to `0`, with `origin["kind"]` set to `"task-notification"`?** Nothing is broken. When several background tasks finish close together, Claude Code can answer all their notifications in a single turn. You still get one result per notification, in order. Every one except the last has zero turns and an empty `result`, and the last holds the shared answer. `origin` needs Python Agent SDK 0.2.137 or later.

**Check 4: what does `terminal_reason` say?** It records why the query loop ended, with values such as `"completed"`, `"max_turns"` and `"api_error"`. `"aborted_streaming"` or `"aborted_tools"` means the turn was cut short, commonly by `interrupt()` or by a permission callback returning `PermissionResultDeny` with `interrupt=True`. The field is `None` on CLI versions that predate it, on local commands such as `/voice` or `/usage`, and on synthesized error results from a fatal session failure.